**Q: I run a few Claude Code Remote Control sessions and can't tell them apart on the web. How do I give one a title of my own?**

Pass a name when you start Remote Control. Claude Code 2.1.69 added an optional name argument to both the `/remote-control` slash command and the `claude remote-control` command. As a slash command, the name follows directly:

```
/remote-control My Project
```

With `claude remote-control`, use the `--name` flag:

```bash
claude remote-control --name "My Project"
```

The name sets a custom session title that is visible in claude.ai/code. Since the argument is optional, both commands can still be run without it.